Claude's context window is drawn down by two tool-related sources in an agent built on Claude Platform. The first is tool definitions, the schemas that describe each available tool. The second is `tool_result` blocks, which carry tool outputs back into the conversation and accumulate as turns go by. When a long-running agent has many tools or takes many turns, these two sources can exhaust the available context before the task is complete.